**`query` with all skills enabled (TypeScript)**

`query`, imported from `@anthropic-ai/claude-agent-sdk`, starts a TypeScript Claude Agent SDK session. The options below enable every discovered Agent Skill and pre-approve `Read`, `Write` and `Bash`. Since `cwd` is `process.cwd()`, run the code from a project that has `.claude/skills/` in the current directory or any parent up to the repository root.

```typescript
import { query } from "@anthropic-ai/claude-agent-sdk";

for await (const message of query({
  prompt: "Help me process this PDF document",
  options: {
    cwd: process.cwd(),
    settingSources: ["user", "project"],
    skills: "all",
    allowedTools: ["Read", "Write", "Bash"]
  }
})) {
  console.log(message);
}
```